**EFS availability and eligibility**

Enterprise Frontier Safeguards (EFS) is in public beta for eligible enterprise customers, and it is for an organization's internal use only. Anthropic offers it on the Claude Platform, Claude Platform on AWS, Amazon Bedrock and Claude on Google Cloud. In the November 23, 2026 announcement, support in Microsoft Foundry was described as coming soon. Organizations with HIPAA readiness turned on can't get EFS.